Retyping a chart's values into a prompt was a workaround that people built for earlier Claude models, and Anthropic says such workarounds may no longer be needed. What it recommends now is attaching the visual directly, whether that is a chart, a screenshot, or a diagram, instead of copying out the numbers. This guidance appears in Anthropic's November 12, 2026 advice on working with Claude Opus 5.5.